Six digits is the length of the code that joins a customer to a support agent in Zoom's web co-browsing library, where the agent follows the customer's browser live. The code is a secure PIN, and sessions are built around it. According to the zoom-cobrowse-sdk reference skill in Anthropic's knowledge-work-plugins repository, this 6-digit PIN is how the Zoom Cobrowse SDK makes the customer-to-agent connection.